**I keep pasting the same `RequestOptions` timeout into every Claude call across our Java codebase. There has to be a tidier way, right?**

There is: move it to the client. The Anthropic Java SDK's client builder has a `timeout` method that takes a `java.time.Duration` and becomes the default for all method calls made through that client.

```java
import com.anthropic.client.AnthropicClient;
import com.anthropic.client.okhttp.AnthropicOkHttpClient;
import java.time.Duration;

AnthropicClient client = AnthropicOkHttpClient.builder()
    .fromEnv()
    .timeout(Duration.ofSeconds(30))
    .build();
```

Check your streaming code before choosing the value. A whole-request timeout like 30 seconds also ends any stream that runs longer than 30 seconds.